`--globoff` is the curl flag needed when calling Claude Platform's Usage and Cost Analytics API (beta), because parameter names such as `group_by[]` contain square brackets. Every curl request also has to carry the `anthropic-beta: analytics-usage-cost-2026-08-24` header.

```bash
curl --globoff \
  "https://api.anthropic.com/v1/organizations/analytics/usage?starting_at=$START&group_by[]=model" \
  -H "x-api-key: $ANTHROPIC_API_KEY" \
  -H "anthropic-beta: analytics-usage-cost-2026-08-24"
```

Users of the SDKs or the `ant` CLI skip this work: those clients add the header and fetch later pages themselves. PHP does the fetching through `pagingEachItem()`, and Ruby through `auto_paging_each`.